Coinbase gave a testimonial, published on Anthropic's financial services page, about Anthropic's multi-cloud solution. The company said the solution "exceeded our performance benchmarks and met all our security requirements." Looking ahead, Coinbase said it thinks Claude will help it build solutions for different customer segments and bring a billion customers to the crypto economy. That figure is Coinbase's expectation, not a reported result.